**Q: Would an off-by-default settings field where users tell Claude "always be brief" or similar be harmless? Most people would never switch it on.**

It's ruled out if you want the guardrail on instructions for a non-promptable offering, which is an offering on Claude Platform whose product enforces limits on what end customers can send or see. Under that guardrail, you write every instruction that Claude receives. A field like the one you describe is a "custom instructions" feature, and end customers shouldn't be able to add custom instructions even as an option. Leaving it off by default still makes it an option.

The same guardrail says that end customers can't change the system prompt or choose Claude's tools.